**A colleague told me the live progress pane in the Code Modernization plugin is a required, generally released part of it. True? And what else comes in the package?**

Your colleague is mistaken on both counts. The live progress pane is optional, and it is in early access. Code Modernization, the Claude marketplace plugin for guided modernization of legacy codebases, includes three other things alongside the pane: security hardening, a one-page report, and specialist agents. The early access label in the plugin's listing is attached to the live progress pane. All four are included with the guided process that starts with the `/modernize` command.